A member of a Claude Team or Enterprise organization may try to pass a marketplace plugin to a coworker and find only a link to copy or a view of who has access. The cause is the plugin's origin. Handing a plugin to named people is limited to plugins the member personally created or uploaded, which excludes marketplace plugins and those the organization supplies. On anything that isn't the member's own, copying the page link or showing access is the whole function of **Share**.